**What happens between my question and the answer in ClickHouse Agents?**

Four things happen. ClickHouse Agents is the Claude-powered conversational feature built into ClickHouse Cloud, and when you ask it something, the agent first interprets your intent, working out what you are after. It then plans the steps needed to get there. Next it calls tools, specifically the tools that you have configured for it. Finally it returns the results to you. Because the agent handles this sequence of interpreting, planning, calling tools and reporting back, you can explore your ClickHouse data without writing SQL or orchestration logic yourself.